Amara installed the Claude desktop app many months ago. Today she edited its settings file to try a weather tool she built, switched back to the still-open window, and saw no change.

Testing a Model Context Protocol (MCP) server with Claude for Desktop takes a few steps in order. An MCP server is a program that supplies capabilities such as tools the LLM can call, and Claude for Desktop is the host that launches it. First, install the app from https://claude.ai/download, or, if it is already installed, update it to the latest version. Next, add the server under the `mcpServers` key of `claude_desktop_config.json`, creating the file if it does not exist. Finally, save the file and restart Claude for Desktop.

Amara skipped the update and the restart, so she does both. The MCP UI elements show up only if at least one server is properly configured.